A freelance automation consultant is wiring a no-code HTTP step for a client who wants to look up a staff member's place in a Workspace. The form asks for a header name and a header value for credentials, and she doesn't know where the API key belongs.

The documented example request for the Claude API's Get Workspace Member endpoint sends the key as a bearer token. That means the header name is `Authorization`, and its value is the word `Bearer`, a space, and then the key:

```
Authorization: Bearer $ANTHROPIC_API_KEY
```

Here `$ANTHROPIC_API_KEY` is a shell variable holding the key, so in her form she substitutes the actual key. The request itself is `GET https://api.anthropic.com/v1/organizations/workspaces/{workspace_id}/members/{user_id}`.